A university lecturer is preparing a class on how open standards get made, using the Model Context Protocol (MCP) as the example. A student asks how long one specification version takes from first discussion to publication, and she needs a clear timeline for the whiteboard.

SEP-3398, the MCP process proposal accepted on 2026-10-14, answers this. Every specification release has an eight-month cycle, and the clock starts eight calendar months before the target release date. The cycle runs in this order:

1. Two months of planning.
2. A defined window in which the Core Maintainers review proposals.
3. Stabilization, which ends with publication.

For a release targeted at late March, she can draw planning starting in late July of the previous year. Exact dates come from the published release calendar for that cycle.